**Q: A coworker told me I could have my first Claude skill working in half an hour or so. Is that realistic?**

That fits Anthropic's estimate, with conditions attached. When it announced "A complete guide to building skills for Claude" on January 29, 2026, Anthropic said to expect about 15-30 minutes to build and test a first working skill. A skill teaches Claude a workflow once so that Claude applies it consistently. The figure assumes two things: that you already know the top 2-3 workflows you want to automate, and that you build using the skill-creator. The 15-30 minutes includes testing as well as building, and it refers to your first working skill.